To hold back some test prompts for her research-summary Agent Skill, Mei cut her list at the twelfth line. Since she had written all the should-trigger prompts first, nearly every positive landed in one half. She also re-cut the list each round, so scores could not be compared.

When splitting eval queries into a train set (used to guide changes to the skill's `description`) and a validation set (used only to check generalization), three rules apply. Each set needs a proportional mix of should-trigger and should-not-trigger queries. The queries should be shuffled randomly. The split should stay fixed across iterations so that results remain comparable.

Mei can store the result in two files, `train_queries.json` and `validation_queries.json`, and run her eval script against each one separately.